UST, a global digital transformation company, is putting Claude to work inside high-stakes engineering environments, according to the UST case study on claude.com. The environments in question are ones such as silicon validation, network operations, and claims processing. The case study says that reliability and safety in this kind of work have historically depended on two things: manual test scripting and specialist review.